Matching a TRES ledger transaction to an ERP document cannot start from nothing. The user must provide a transaction hash, an invoice/bill identifier, or both. For the document, the human-facing `invoiceNumber` or `billNumber` works, and so does the numeric internal ID; the hash is the best input because it pins the match at once. Uncertainty over whether an identifier is a bill or an invoice is handled by trying both lookups. These input rules belong to tres-invoice-bill-matching, a TRES Finance plugin skill for Claude Code.